A data scientist once received a review listing forty vague worries, such as "some labels may be stale," and could act on none. She asks what a Claude review of her evaluation is meant to contain.

Under `audit.md` in the eval-audit-and-sweep skill, from Anthropic's "Picking the Right Model" workshop (cwc-workshops repository), Claude is told to cite the actual file, function, task ID or transcript line. Its model of an actionable finding is "Task 14's expected answer looks stale, the library changed its default in v3". Claude should say plainly when part of the eval is fine rather than manufacture a concern, and report only the handful of findings that matter most, since listing minor deviations buries the important ones. For small code changes, such as pinning a seed, adding a status field, normalising a string before comparison or logging the usage block, Claude should offer to make them.